Fixtures or a test instance are what make an eval reproducible when the Claude app flow being tested depends on live external state. Such state includes a database, a search index, or a customer's private documents. Whether fixtures or a test instance already exist shapes everything downstream in the eval design, so the dependency should be noted at the start, while the flow is first being understood.